**Q: Say the audit comes back clean. Does the eval-audit-and-sweep skill still recommend anything?**

Yes. Its `audit.md`, in Anthropic's cwc-workshops repository, has Claude suggest two practices whatever the audit finds. The first is to maintain the eval as a living suite, like a test suite: failure modes found in production become new cases, saturated items are retired or hardened, and the grader is re-calibrated when it drifts. The second is to have a strong model read the tasks, the rubric and a handful of graded transcripts and point out where a reasonable person might disagree with a label. The scaled-up form makes one isolated judgement per task and yields a shortlist for human review, not a substitute for it.